`market-researcher`, the managed-agent template in Anthropic's anthropics/financial-services repository, shares the same source as the Cowork plugin of the same name. Its directory, `managed-agent-cookbooks/market-researcher`, is the Managed Agent cookbook for deploying the agent through `POST /v1/agents`. Like the other templates in that repository, the directory is a deploy manifest that references the canonical system prompt and skills from the matching plugin.